Grace, a web agency owner, worries that a Claude Code session might save a file somewhere it should not or put a password into it. She wants a check that runs before any file is written or changed.

The plugin-dev hook-development skill has an example for this case. It is a PreToolUse hook, meaning that it executes before a tool runs, and it is prompt-based, so a language model does the evaluation:

```json
{
  "PreToolUse": [
    {
      "matcher": "Write|Edit",
      "hooks": [
        {
          "type": "prompt",
          "prompt": "Validate file write safety. Check: system paths, credentials, path traversal, sensitive content. Return 'approve' or 'deny'."
        }
      ]
    }
  ]
}
```

The matcher is "Write|Edit". The prompt names four things to check and asks for 'approve' or 'deny'. In a plugin's hooks.json, Grace wraps this in `{"hooks": {...}}`.